Post-launch communications in week 1 of a Claude Cowork rollout share early usage tips and quick wins. They highlight specific tasks that users successfully delegated to Claude, and they emphasize the deliverable each person received, not merely that the person used Cowork. Early success stories should come from pilot users or champions, the enthusiastic adopters who support their departments. The week's messages also include a reminder about training resources and the support channel.